An agent loop that loads skills on demand needs each skill to say what it covers and when it should be loaded. One or two sentences do that job, written in the words a user would use, and they must not sound like any other skill. Anthropic's single agent loop kit puts these sentences in the `description` field of its skill template, next to a short kebab-case identifier in the `name` field:

```yaml
name: short-kebab-case-name
```

Both fields sit in the YAML frontmatter at the top of `skill/templates/skill-template.md`, in the GitHub repository anthropics/single-agent-loop-kit.